**Our clinic uses the formal review queue in the claude-for-legal clinic plugin. Am I right that an incoming student won't get a handoff memo until the professor has dealt with it?**

You're right. Under the formal review queue supervision style, the `/semester-handoff` skill in Anthropic's legal-clinic plugin sends every handoff memo into the review queue before it is released to the incoming student. The memos route to `/supervisor-review-queue`, and the professor has three options for each: approve it, edit it or return it.

This routing applies when formal review is enabled in the supervision style of the clinic's `CLAUDE.md`. The other two styles, configurable flags and lighter-touch, handle review differently.